Platform engineer Nadia keeps her company's in-house add-on packages in a repository. She wants a release job that registers new ones, changes existing ones and clears out those the team has abandoned.

The Anthropic Python SDK manages organization plugins through `client.organization.plugins`, whose five methods match those chores.

```python
# client: an Anthropic Python SDK client
plugins = client.organization.plugins
plugins.create(**create_params)
plugins.list()
plugins.retrieve(plugin_id)
plugins.update(plugin_id, **update_params)
plugins.delete(plugin_id)
```

On /v1/organizations/plugins, `create` sends a POST and `list` sends a GET that returns `SyncPageCursor[Plugin]`. On /v1/organizations/plugins/{plugin_id}, `retrieve` is a GET, `update` is a POST and `delete` is a DELETE. Create, retrieve and update each return a `Plugin`, and delete returns a `DeletedPlugin`. Every method except `delete(plugin_id)` accepts `**params`, including `retrieve(plugin_id, **params)`.